**Hiding `~/.ssh` and allowing plain HTTP in the Claude Code sandbox**

Whether common credential locations like `~/.ssh` and `~/.aws` are hidden by Claude Code's Bash sandbox is chosen with `sandbox.credentials.preset`. On a trusted test network where a service uses plain HTTP, credentials masked by the sandbox can reach that service by way of `sandbox.credentials.allowPlaintextInject`. Project settings (`.claude/settings.json`) and local settings (`.claude/settings.local.json`) cannot hold either key, which leaves user settings and organization-deployed managed settings.